Amara, a product manager at a travel company, is collecting what her Android developers need from the account administrator. The app will offer live chat and also let travelers book a call back for later, and she does not know which values to request. The Zoom plugin's Contact Center Android runbook, in Anthropic's knowledge-work-plugins repository, sorts Zoom Contact Center credentials by use case.

An `entryId` is needed for chat, video and ZVA entry points. An `apiKey` is needed for scheduled callback and for campaign/tag use cases. Since Amara's app combines chat with scheduled callback, she asks for both. The runbook names one further check with a condition attached: if in-client app behavior is needed, the Zoom App credentials and the required scopes should be verified as well.